**Troubleshooting: members of a self-serve Claude Enterprise organization can't use Claude**

**Symptom:** One member, or everyone, reports that usage has stopped.

**Where to look:** Open Organization settings > Usage. The page lists month-to-date spending for each member, the current spend limit status, and, on self-serve plans, the credit balance.

**Cause 1: the credit balance is zero.** Self-serve organizations share one pool of credits, so a single heavy user can exhaust it sooner for all. At zero, the entire organization loses usage until an Owner purchases more credits. Afterward, use monitoring and spend limits to manage how fast the pool drains.

**Cause 2: credits remain, but a spend limit was reached.** Having credits left doesn't override a limit. Usage stops for a member who hits their individual limit or the organization limit. In the "Blocked by a spend limit" section, click "Blocked right now" to see which users are currently locked out. "Near their limit" counts users approaching their limit, and "Member-days lost this month" totals the organization's days of blocked usage this month, compared to the same day last month. Owners can adjust limits at any time. The same page lets you raise a seat type's default or increase the limits of the members who reached it.

**Cause 3: the member's extra-usage spend limit is $0.** That value turns extra usage off for the person entirely. They can show up in "Blocked right now," but their time isn't counted as lost to a spend limit. The member-days figure and the section's chart cover only members whose limit is above $0 and who reached it.